**The Anthropic VC Partner Program: An Overview**

The Anthropic VC Partner Program is the arrangement through which Anthropic partners with venture capital (VC) firms, which are investors that fund startups. The startups that a firm has invested in are its portfolio companies. Anthropic describes its partners as firms that back "fast-growing, AI-native startups," and it invites a fund to apply if the fund is actively investing in founders building on AI and wants to connect its portfolio companies with Claude. The application is at claude.com/contact-sales/vc-partner.

The intended applicant is described by what it invests in and by how its portfolio relates to Claude. On the first point, the program is meant for venture capital firms that invest in AI-native startups across stages. On the second, the firm's portfolio companies should either be building on Claude already or be eager to adopt it.

When Anthropic evaluates a prospective VC partner, it considers multiple factors and names three of them. The first is fund performance and market traction. The second is the maturity and scope of the fund's AI investment strategy. The third is existing Claude adoption and integration among portfolio companies. Anthropic introduces these with the words "including but not limited to," so other factors can also count.

Claude use therefore appears at two points. Eagerness to adopt Claude is enough for a portfolio to match the description of who should apply, while adoption and integration that already exist are among the factors that Anthropic weighs during evaluation.